An attestation change can be absent from a SIEM system even though the pipeline reads every activity type in Claude Platform's Compliance API Activity Feed. One cause is timing. A Security posture activity may become queryable later than the usual 1-minute indexing lag, stamped with a `created_at` that the reader has already passed. If each request continues from a cursor or moves `created_at.gte` ahead, that activity is never returned. The flaw lies in reading only forward, and unfiltered integrations share it.